A live coding assistant pays extra for quicker replies on Claude Opus 5, and the company also runs a background agent for overnight refactors. While moving both to Claude Fable 5.2, the developer finds a special header and a speed setting in the config and asks which to keep.

Both belong to fast mode, enabled with `speed: "fast"`. On Claude Opus 5 it is a research preview that needs the `fast-mode-2026-02-01` beta header. Claude Fable 5.2 supports it in Messages API requests on the Claude API without the header, and requests that still send the header keep working. Claude Mythos 5.2 also supports fast mode in Messages API requests with no header.

The live assistant keeps `speed: "fast"` and can drop the header. The overnight agent, if it runs in Claude Managed Agents, should have `speed: "fast"` removed. The setting also comes out wherever fast mode isn't available for the target model.